Enabling the memory tool in a Claude API request changes how Claude 4 and later models approach a task. Before starting, Claude automatically checks its memory directory. During the work, it saves what it learns in files under `/memories`, and in later conversations it reads those files to resume earlier work. The tool is turned on with this `tools` entry:

```json
{"type": "memory_20250818", "name": "memory"}
```